**Q: Through Claude Platform on AWS, `external_storage_id` for our AWS storage is the bucket ARN instead of an `estrg_` ID, right?**

A: Right, provided that the storage's `provider_config.type` is `aws`. In the Anthropic Terraform provider's `anthropic_beta_workspace` resource, `inference_data_privacy.safeguards_storage.external.external_storage_id` is the External Storage ID, which starts with `estrg_`. Through Claude Platform on AWS, storage whose `provider_config.type` is `aws` has its bucket ARN as its ID instead, in the form `arn:<partition>:s3:::<bucket_name>`. Here `<partition>` is the partition of the bucket's region.

```terraform
safeguards_storage = {
  external = {
    external_storage_id = "arn:<partition>:s3:::<bucket_name>"
  }
}
```

The same rule applies to `external_storage_id` under `transcripts_storage.external`.